**Exercise: find the limit that binds first for two Start tier jobs**

Claude API standard limits per minute cover requests (RPM), input tokens (ITPM), and output tokens (OTPM). Every Opus, Sonnet, and Haiku group has the same token limits: 2,000,000 ITPM and 400,000 OTPM on Start, 5,000,000 and 1,000,000 on Build, and 10,000,000 and 2,000,000 on Scale. Request limits vary:

| Models | Start | Build | Scale |
| --- | --- | --- | --- |
| Fable 5.2, Fable 5.1/5, Opus 5.6/5.5, Sonnet 5.6/5.5, Haiku 5.5 | 4,000 | 10,000 | 13,000 |
| Opus 5, Opus 4.x, Sonnet 5, Sonnet 4.6, Haiku 4.5 | 1,000 | 5,000 | 10,000 |

**Job A** tags support tickets, each using 300 uncached input tokens and 60 output tokens. On Claude Haiku 4.5, 1,000 RPM consumes 300,000 ITPM and 60,000 OTPM, so the request limit binds. On Claude Haiku 5.5, 4,000 RPM consumes 1,200,000 ITPM and 240,000 OTPM, and requests still bind.

**Job B** sends 50,000-token prompts to Claude Sonnet 5 with an 80 percent cache hit rate. Cache reads don't count toward the default ITPM limit, so each request counts 10,000 tokens and ITPM binds at 200 requests per minute. That equals 10,000,000 total input tokens: 2M uncached plus 8M cached. The cached tokens are still billed, at the cache read rate, which is a fraction of the base input price.

If Job B's replies average 1,500 tokens, it uses 300,000 OTPM. Setting `max_tokens` to 8,000 leaves that figure unchanged, because OTPM applies in real time to generated tokens only.